An admin at a travel company is registering a Claude Tag gateway whose server currently answers under a path, on an unusual port. He notices that the console's test can be skipped and hopes that skipping it will let the address through.

It won't. According to the README of anthropics/claude-tag-wif-gateway-sample, when an admin registers the gateway's audience address (its public address, which tokens carry in `aud`), the console runs a connection check unless the admin skips it with a recorded reason. The address rule holds either way: the console accepts only `https://` plus a lowercase host name, on the standard port, with no path, query string or trailing slash, whether or not the check is skipped.

He needs to serve the gateway at an address shaped like `https://gateway.example.com` first. If he still skips the check, he has to record a reason.